A signature from a certificate authority (CA) that was never added to the tunnel doesn't qualify when you issue your own server certificate for a Claude Enterprise MCP tunnel. Neither does one from a CA that is revoked or expired, or one that isn't direct. The signer has to be a CA that is active on the tunnel. The server certificate also has to point back to its signer by matching the CA's `SubjectKeyIdentifier`, and the required extension that holds the matching value is `AuthorityKeyIdentifier`.